The MCP Server Card Working Group defines Server Cards for Model Context Protocol servers, but it does not build a general-purpose MCP server registry or catalog. Its charter marks such a registry or catalog as out of scope and gives the reason: that area is owned by the Registry Working Group, which appears in the charter as the Registry WG.